`unrestricted` is the networking mode a Claude Managed Agents (beta) environment receives when an API create request leaves out the `networking` field. That mode gives the cloud sandbox full outbound access except for a general safety blocklist, so API requests should state `networking` explicitly. The Claude Console behaves differently: its form for creating an environment opens with **Limited** selected and nothing else allowed.